**Design note: why agent memory is split into two halves**

*Context.* The guided demo in Anthropic's Agent SDK workshop is a company-briefing agent built with the Claude Agent SDK in Python. With `ENABLE_MEMORY = True` in `config.py`, it keeps user preferences across sessions in `memory_store.json`.

*Decision.* Memory is written through a tool and read through a hook. Both pieces are needed.

*Writing is a choice.* Deciding that "keep briefings under 200 words" is worth saving takes judgment, so the write path is a tool. Tools show up in the model's tool list, and the model triggers them mid-turn whenever it decides to. The demo registers the memory server and allows its tools:

```python
mcp_servers["memory"] = make_memory_server()
allowed_tools.extend(["mcp__memory__save_memory", "mcp__memory__list_memories"])
```

*Reading is automatic.* Remembered context should arrive without anyone requesting it, so the read path is a hook, a callback that the SDK triggers on a fixed lifecycle event. The model cannot see hooks and does not know that this one exists.

```python
hooks = {"UserPromptSubmit": [memory_hook]}
```

Each time a user message is about to be sent, the hook reads the store and returns the saved notes as `additionalContext`, which the SDK weaves into the system context. The model receives the notes, while the mechanism that delivered them stays hidden from it.

*Implementation.* Both halves live in the demo's `memory.py`. The tool half follows the same pattern as the demo's research tools: the `@tool` decorator plus an MCP server. The hook half has a different shape, namely an async function with a specific signature, wrapped in `HookMatcher`.